`ANTHROPIC_API_KEY` is the name of the repository secret that holds the Anthropic API key for the Claude Code Base Action, a GitHub Action that runs Claude Code. To create it, a user opens the repository's Settings, goes to "Secrets and variables" → "Actions", clicks "New repository secret", enters the name `ANTHROPIC_API_KEY` and pastes the key as the value. The workflow then refers to the secret like this:

```yaml
anthropic_api_key: ${{ secrets.ANTHROPIC_API_KEY }}
```